`plugin_id` and `target` are the two path parameters of the Set Plugin Installation Setting endpoint in the Claude Plugins API, `POST /v1/organizations/plugins/{plugin_id}/installation_settings/{target}`. Both are strings. `plugin_id` is the ID of the Plugin and is prefixed `plugin_`. `target` names whose setting is written: the literal `organization` selects the Plugin's organization-wide setting, and an RBAC Group's ID, prefixed `rbac_group_`, selects that group's own setting. The Plugins API is for Claude Enterprise organizations only.